Volunteers at an animal shelter dictate intake reports, and Claude Sonnet 5.5 converts them to records through structured outputs, the Claude Platform feature that makes output follow a JSON schema. Nicknames mentioned in the dictation sometimes vanish, although every request succeeds. The schema is:

```json
{
  "type": "object",
  "properties": {
    "nickname": { "type": "string" },
    "species": { "type": "string" },
    "kennel": { "type": "integer" }
  },
  "required": ["species", "kennel"],
  "additionalProperties": false
}
```

Position is the cause. On Claude Mythos Preview and models numbered 5.5 or lower, Claude writes properties in the order the schema lists them, required or not. It may skip an optional property, and once it has written a later one it can't return. If Sonnet 5.5 begins with `species`, then `nickname` can no longer appear, even when the input contains one. Listing `nickname` after the required properties is one remedy.